**Q: Our team has been planning around a new MCP spec landing in December 2026. Is that still the date?**

That target has moved. According to the Model Context Protocol (MCP) roadmap updated 2026-11-16, the next specification release is targeted for March 30, 2027, which replaces the earlier December 2026 target. The March 2027 release is the first one on MCP's six-month release cycle, and it uses the planning that was completed in August 2026. Treat March 30 as a target, because the roadmap reflects current thinking and makes no firm commitments. The 2027-03-30 release page at https://voting.modelcontextprotocol.io/p/releases/2027-03-30 lists the exact milestone dates.